**Do skill checks skip folders other than `skills/`?**

*I figured only `skills/` gets inspected, so I moved my half-finished skills to `drafts/` and listed that path under `skills` in the manifest.*

They are checked there too. The Claude Enterprise Plugins API applies its skill rules to `skills/` and to any path that the manifest (`.claude-plugin/plugin.json`) lists under `skills`.

Every `SKILL.md` in those places needs valid YAML frontmatter that holds both a `name` and a `description`. Neither value may contain XML tags such as `<example>`. Skill names must also be unique within the plugin, so a draft that shares its name with a finished skill in `skills/` breaks the rules. A violation means a `400` with no plugin or version stored.